`containerEnv` in `devcontainer.json` holds environment variables that apply to every Claude Code session in a dev container.

```json
"containerEnv": {
  "CLAUDE_CODE_DISABLE_NONESSENTIAL_TRAFFIC": "1",
  "DISABLE_AUTOUPDATER": "1"
}
```

Here `CLAUDE_CODE_DISABLE_NONESSENTIAL_TRAFFIC` opts out of telemetry and error reporting, and `DISABLE_AUTOUPDATER` stops Claude Code from auto-updating after install. The first variable has a side effect: it turns off feature-flag evaluation as well, which leaves Remote Control and the other features that need feature-flag fetching unavailable to sessions in the container.